"Correct the setup error" is the required action whenever setup fails while you replace a setup-created certificate authority (CA) on a Claude Enterprise MCP tunnel. Fix the error and run setup again before you continue. If you move on without doing so, the failure stays hidden: the proxy serves its current certificate until that expires, and the daily renewal doesn't report the problem until 30 days before that date.